**Sign in with your organization** is the button that users see when they next open Claude Desktop after gateway single sign-on is deployed. It opens the organization's sign-in page, such as the Microsoft Entra page, in their browser. Afterward the app keeps users signed in and refreshes the token in the background. If the session is revoked or expires under the tenant's policy, Claude Desktop shows a **Sign in again** prompt, which reopens the sign-in page in the browser.